**Q: Our team has years of conventions. What does the Foundations webinar say about getting Claude Code to understand our codebase and follow our standards?**

Anthropic's "Claude Code: Foundations" webinar devotes one of its three learning topics to teaching Claude Code how your codebase works, and it names three kinds of tools. The first is `claude.md`, which serves as the project briefing. The second is a pair of commands, `/init` and `/clear`, used to manage context. The third is a group made up of skills, plugins and sub-agents, which encode a team's standards and best practices. For a team with established conventions, that third group is the one the webinar ties to team standards.